Dana tests six internal MCP servers against the same company identity provider (IdP), and she was about to look for a place to type the login details into each server's form. The MCP Inspector web client has a single place for them: **Client settings**, in the header. It holds install-level configuration, meaning values that belong to the Inspector installation as a whole, and every server in the list shares them.

The Inspector saves these values to `client.json`. The enterprise IdP client secret is handled differently and goes to the Inspector's secret store, so Dana won't find it in that file. The webhook receiver address for Events is also absent, because the Inspector never saves it. A footer at the bottom of the Client Settings dialog names the secret store in use.